**The Connector Request object returned on approval**

The Connector Request object is what the Admin API's Approve Connector Request endpoint returns with HTTP 200. It gathers the requests that the organization's current members made for one directory connector. Its fields are `type` (always `"connector_request"`), `status` (such as `"approved"`), `blocked`, `connector_id`, `created_at`, `latest_requested_at`, `directory_connector`, `resolution_id`, `resolved_at` and `resolved_by`. The endpoint is part of the Connectors API, which is in beta and available to Claude Enterprise organizations only. It is unavailable to Claude Console organizations and to organizations with HIPAA readiness enabled.